**Mocking the Managed Agents stream for unit tests. What would a realistic agent reply look like on the wire?**

Two lines per message. The Claude Managed Agents stream (beta `managed-agents-2026-04-01`) uses server-sent events (SSE), where an `event:` line names the event and the `data:` line after it holds the JSON:

```
event: agent.message
data: {"type":"agent.message","id":"sevt_...","content":[{"type":"text","text":"I'll review..."}],"processed_at":"..."}
```

The name on the `event:` line is repeated as `type` in the JSON. Give your fixtures IDs that begin with `sevt_`, the prefix of session event IDs, for example `sevt_abc123`. The reply text sits in a `content` array of text blocks, and the event also has a `processed_at` field. Status events such as `session.status_running` follow the same two-line pairing.